Improving educational or editorial pages is the goal of one Microsoft Clarity skill on the Claude marketplace. To get there, it interprets three things drawn from Clarity's aggregate Content Insights: reading metrics for articles and content, headline abandonment, and browsing patterns. That skill is clarity-content-insight-depth, included in the Clarity Insights Skills - Automations.app plugin.